**What does `posture_evaluation_failed` mean, and should I open a support ticket?**

It appears as `error.details.error_code` on a 503 `overloaded_error` from the Compliance API's Security posture endpoint, and it means the result could not be produced. Don't file a ticket on first sight. Wait for `retry-after`, then retry. If the error recurs for the same organization on later runs, contact Anthropic support once.

A 503 without an `error_code` is a different case, as is a 504 `timeout_error`. Both are temporary failures, and the right response is to retry with exponential backoff. Your error handler should therefore look at `error.details.error_code` on a 503 before choosing between the `retry-after` path and the backoff path.